Switching endpoints does not get around the access token rule when a script wants to enable an API key through the Admin API. In a Claude Console organization, enabling a key changes who has access, so it is a sensitive action whichever route is taken, and by default it requires an `org:admin` access token. The two routes are sending `"status": "active"` to `POST /v1/organizations/api_keys/{api_key_id}` and calling `POST /v1/organizations/api_keys/{api_key_id}/enable`.